**I thought Claude in PowerPoint was only for making new decks. Mine already exists and it's bloated. Is it any use here?**

Yes, Claude for PowerPoint works on existing presentations, and you can refine one iteratively, tightening or restructuring it a request at a time. To thin out a crowded slide, try "Simplify the text on slide 3, it's too dense." To merge overlapping material, use "Combine slides 5 and 6 into a single summary." For a text-heavy ending, ask "Make the recommendations section more visual." Claude makes these edits while preserving formatting and surrounding context, without regenerating the whole deck. Review each change before you finalize the presentation.